**Q: Which model IDs get a must-fix flag from `model-check` in Claude Cookbooks, and why?**

The must-fix flag goes to retired or deprecated models, meaning those that the model-deprecations page lists as Retired or Deprecated. The `model-check` command in anthropics/claude-cookbooks offers these examples:

- any `claude-3-*` ID
- `claude-opus-4-0`
- `claude-opus-4-1`
- `claude-sonnet-4-0`
- `claude-sonnet-4-5`

The reason the command gives is that requests to such a model fail now or will fail after the retirement date. Superseded models, which are still served but have a newer model in the same family, are handled differently: Claude recommends an update for those unless the file pins the model for a documented reason.